Someone maintaining a kiosk app that joins Zoom meetings on Windows wants it to sit quietly until there is something to handle. In the Zoom plugin's Windows message loop guide, the call that behaves this way is `GetMessage`. It is blocking: when the application's message queue is empty, it waits rather than returning, and the guide rates its CPU usage as efficient. The trade-off is low flexibility, and the guide points to the non-blocking `PeekMessage` for timeouts and condition checks instead. Its blocking pattern looks like this:

```cpp
MSG msg;
while (GetMessage(&msg, nullptr, 0, 0)) {
    if (msg.message == WM_QUIT) {
        break;
    }
    TranslateMessage(&msg);
    DispatchMessage(&msg);
}
```

Each dispatched message is how the Zoom Windows SDK gets its callbacks delivered to the kiosk app.